**Q: When someone switches teams, I change their Claude Enterprise role and move them between groups. Which Admin API permissions does that take?**

That workflow touches both write scopes of Admin API user management. Changing the role needs `write:members` on your Enterprise Admin API key. Taking the person out of one group and adding them to another needs `write:rbac_groups`.

The split holds for related tasks. `write:members` also removes members, creates and withdraws invites, and signs a member out everywhere (a beta action). `write:rbac_groups` also creates, renames, and deletes groups.

Assigning the `managed` role requires both scopes together. Neither one covers read endpoints, so add `read:members` and `read:rbac_groups` if the script looks things up first.